An upgrade ticket for a CAD plugin reads "move all deployments from Claude Opus 5.5 to Claude Opus 5.6". The plugin tells Claude about a change of units in the middle of a design session, and one deployment runs on Microsoft Foundry (hosted on Azure).

That in-session update is a mid-conversation system message, a `{"role": "system"}` entry appended to `messages` in the Messages API so that the cached prefix survives. Claude Opus 5.6 supports it on Amazon Bedrock (bedrock-runtime, through InvokeModel only and not Converse), Claude Platform on AWS, Claude Models on Google Cloud (Google managed) and Microsoft Foundry (hosted on Anthropic). It is not listed for Microsoft Foundry (hosted on Azure).

The ticket should be split. Deployments on the four listed platforms can move to Claude Opus 5.6. The Azure-hosted one can stay on Claude Opus 5.5, which is listed there.